**All Amazon Bedrock requests return 502 through Claude apps gateway on EC2**

When a Claude apps gateway container on EC2 answers each Amazon Bedrock request with a 502 and logs `Could not load credentials from any providers`, its request for instance metadata is being blocked. ECS task roles are the preferred option where they are available, since the direct fix affects all containers on the instance and otherwise belongs on an instance dedicated to the gateway. That fix raises the IMDSv2 hop limit from its default of 1 to 2, through the launch template or the AWS CLI:

```bash
aws ec2 modify-instance-metadata-options --instance-id <id> --http-put-response-hop-limit 2
```